The Spend by tag page is where Claude Enterprise admins find the spend for tagged chats, Claude Code sessions, and Cowork tasks. Spend there is shown by tag, so work that users labeled with a cost code such as CC-1042 can be seen by that code. Tagging these kinds of work is part of the beta that Anthropic announced on December 11, 2026.